**I put only the "turn off connections to Anthropic" keys in `/etc/claude-desktop/managed-settings.json`, and now Claude Desktop tries to load claude.ai. Why?**

Those keys must not be in `/etc/claude-desktop/managed-settings.json` on their own. In Claude Desktop on third-party (3P) on Linux, a managed settings file holding only those keys makes the app ignore the user's local configuration. That local configuration includes the inference provider, so the app no longer uses it and tries to load claude.ai.

The keys that turn off connections to Anthropic are still needed if you want to stop the app from contacting Anthropic. They belong with the rest of the configuration that you deliver to the devices, which should arrive before you install the offline Linux package.